The HIPAA configuration is enabled on an Azure subscription and is one of the prerequisites for HIPAA readiness with Claude in Microsoft Foundry. Customers request it through their Anthropic account team. Anthropic's HIPAA Implementation Guide, available at https://trust.anthropic.com/resources, sets out the requirements and lists the features that are covered.